Press releases tell a knowledge management lawyer that a European law has been adopted, but he needs to catch the finished legal text when it is officially published.

For that job, the source catalog of the reg-feed-watcher skill in Anthropic's claude-for-legal regulatory-legal plugin points to EUR-Lex at `https://eur-lex.europa.eu/`. The entry covers publications in the EU's Official Journal (OJ), and the catalog's note reads: "Use for tracking final-form regulations and directives."

He has two ways to reach it. One is the EUR-Lex webservice, which requires a free key; in the catalog's terms, "Key" means a free-but-registered API key. The other is RSS by search. The address was verified as of May 2026, and the catalog cautions that feed URLs change and should be verified again if a source stops returning results.